IDs with the prefixes `fdis_`, `svac_` and `wrkspc_` point to a federation issuer, a service account and a workspace when an Azure workload is connected to the Claude API. All three appear in one resource, along with the scope `workspace:developer` and a 600-second lifetime for the Anthropic access token. That resource is the federation rule, shown in full for a managed identity with v2.0 Microsoft Entra tokens:

```json
{
  "name": "azure-inference-worker",
  "issuer_id": "fdis_...",
  "match": {
    "audience": "<APP_ID>",
    "claims": {
      "oid": "9f8e7d6c-1a2b-3c4d-5e6f-...",
      "tid": "<TENANT_ID>"
    }
  },
  "target": {
    "type": "service_account",
    "service_account_id": "svac_..."
  },
  "workspace_id": "wrkspc_...",
  "oauth_scope": "workspace:developer",
  "token_lifetime_seconds": 600
}
```